**After I send `user.define_outcome` to a Claude Managed Agents session, how do I match later evaluation events to it? Do I pick an ID myself?**

The server generates the ID. The beta session event stream (`GET /v1/sessions/{session_id}/events/stream`) echoes your `user.define_outcome` input event back as a `BetaManagedAgentsUserDefineOutcomeEvent`, and that echo carries the server-generated `outcome_id`.

Save the `outcome_id` when the echo arrives. Subsequent `span.outcome_evaluation_*` events reference it, including `span.outcome_evaluation_start`, which opens an evaluation cycle, and `span.outcome_evaluation_end`, which carries the cycle's verdict. Comparing against the saved value links each evaluation event to the outcome you defined.